**Tier arguments of the Python `resized_size` helper**

Anthropic's reference Python function `resized_size(width, height, max_edge=1568, max_tokens=1568)` returns the dimensions Claude resizes an image to. `max_edge` is the maximum side length in pixels and `max_tokens` is the visual token budget. The default values match the standard resolution tier. Check which tier your model belongs to before calling it, and override both arguments for a high-resolution-tier model.

```python
# resized_size is Anthropic's reference helper, defined in your own code
resized_size(1075, 1520)                                  # standard tier
resized_size(1075, 1520, max_edge=2576, max_tokens=4784)  # high-resolution tier
```